**Which message type serves which application (Claude Agent SDK)**

`ResultMessage`, `AssistantMessage` and `StreamEvent` each suit a different kind of Claude Agent SDK application:

- `ResultMessage` gives the output, the cost, and whether the task succeeded, failed or hit a limit, which is enough when only final results matter.
- `AssistantMessage` shows what Claude is doing each turn, including the tools it called, for progress updates.
- `StreamEvent` provides live streaming in real time, and it requires partial messages (`include_partial_messages` in Python, `includePartialMessages` in TypeScript).